**Headers for creating external storage: version, beta, both?**

Only the beta header is mandatory out of those two. Create External Storage in the Claude API (`POST /v1/organizations/external_storage`), which registers a bucket in your organization's own cloud account, is a beta endpoint. Every request must carry the value `efs-2026-10-01` in `anthropic-beta`. The `anthropic-version` header is optional here, so you may include it or leave it off.

A request that sends both looks like this:

```bash
curl https://api.anthropic.com/v1/organizations/external_storage \
    -H 'Content-Type: application/json' \
    -H 'anthropic-version: 2026-10-21' \
    -H 'anthropic-beta: efs-2026-10-01' \
    -H "Authorization: Bearer $ANTHROPIC_API_KEY" \
    -d '{
          "provider_config": {
            "account_id": "111122223333",
            "bucket_name": "acme-safety-retention",
            "region": "us-east-1",
            "type": "aws"
          }
        }'
```

Removing the `anthropic-version` line is allowed; removing the `anthropic-beta` line is not.